How much an agent may do when deploying depends on where it is deploying. Production is the strictest case: Claude only prepares the release, authorization belongs to the release manager, and a hook script that runs before the action enforces that gate. Development is the loosest, with the agent free to deploy, while staging falls between the two. This arrangement is the "tier the autonomy by environment" step of the CI/CD play in Anthropic's AI-native SDLC playbook.